Settings > Billing is where a paid Claude plan, meaning Pro or Max, gets cancelled. Log in to your Claude account and click your initials or name in the bottom left corner. Navigate to Settings > Billing, find the Cancellation section, and click "Cancel." To avoid charges for the next billing period, do this at least 24 hours before your next billing date.